Transcripts are only part of what a corporate development researcher at a food manufacturer needs. She also wants to find specialists in cold-chain storage, read about their backgrounds, respond to an upcoming event, and check on her own work and account. She wonders whether a plugin for Claude covers any of that.

The GLG plugin for Claude, whose marketplace listing describes access to an expert network directly in Claude, includes five tools that match these needs. Search Experts and Expert Profile are its tools for experts. RSVP to Event is its tool for responding to events. My Projects and My Account round out the group. These five appear by name among the 13 tools listed at claude.com/marketplace/plugins/glg, alongside the tools for the user's own calls and for the library.